**Trying a first Claude agent in TypeScript**

To see a minimal autonomous agent work, a developer needs one command for the packages and another for the script. The packages come from `npm install @anthropic-ai/claude-agent-sdk typescript @types/node tsx zod`, and the script is launched with `npx tsx hello-world.ts`. These are the install and run commands of the Claude Agent SDK "Hello World" example, which lives in the anthropics/claude-agent-sdk-demos repository. Between the two steps, the example also expects an Anthropic API key in the environment and an `agent/custom_scripts` directory.